**I'd like belt and suspenders for Claude refusals in my Ruby app. Should I install the fallback middleware and also send the `fallbacks` parameter?**

Pick one, based on your provider. The Anthropic Ruby SDK offers two routes for falling back to another model after a refusal:

- **Server-side:** where the provider supports it, send `fallbacks` on the beta messages call, such as `fallbacks: [{model: "claude-opus-4-8"}]` with the beta header `server-side-fallback-2026-07-01`. New Claude Fable 5.2 code should do this by default.
- **SDK-side:** on providers without server-side support, `Anthropic::BetaRefusalFallbackMiddleware` retries for you. It is installed when the client is created, with that provider's model ID, and each conversation passes one `Anthropic::BetaFallbackState` on its `client.beta.messages` calls.

When you use the middleware, leave `fallbacks` out of the request.